**Am I right that Zoom for Claude is limited to reading past meetings, with no tools for creating or changing them?**

No, that's mistaken. The Zoom for Claude connector includes meeting management tools alongside its search and retrieval tools. Its Claude marketplace listing names four of them: `meeting_create`, `meeting_update`, `meeting_delete`, and `in_meeting_control`. Going by the names, three concern creating, updating, and deleting a Zoom meeting, and the fourth concerns control within a meeting. The listing provides only the names and does not spell out their parameters or which actions `in_meeting_control` supports. Their presence matches the connector's tagline, "Search, recap, and act on your Zoom meetings."